Yajima, a manga artist quoted in Anthropic's case study of the startup Orange, said: "I'm comfortable with Orange's localization process. While AI plays a role, professionals polish the dialogue and capture the characters' nuances." Yajima was "genuinely happy with how the English versions turn out" and hoped to see their manga translated into as many languages as possible, so that readers worldwide can enjoy it.